A telecom technician at a logistics company wants a room system to reach a Zoom meeting by a dialing address, and he assumes that fetching the address must be a read request. In the Zoom Meetings API it is a `POST`. The meetings reference in the partner-built Zoom plugin for Claude (`anthropics/knowledge-work-plugins`) lists the operation that gets a meeting's SIP URI with passcode as `getSipDialingWithPasscode`, whose name begins with "get" despite the method:

```
POST /meetings/{meetingId}/sip_dialing
GET  /users/{userId}/pac
```

The second line serves his other task, checking which PAC accounts an employee has. `GET /users/{userId}/pac` lists a user's PAC accounts under the operation ID `userPACs`, and it is the only operation under the PAC tag. Both paths follow the base URL `https://api.zoom.us/v2`.